**Q: How should I wire up an export button in my MCP App for Claude so double-clicks and failures don't cause a mess?**

Attach the handler only where Claude offers downloads, ignore clicks while a request is pending, and wrap the call in `try`/`catch`. In this TypeScript, `app` is a connected `App` from `@modelcontextprotocol/ext-apps` 1.1.2 or later, and `contents` holds your files:

```ts
const button = document.querySelector("#export");
const status = document.querySelector("#status");

if (app.getHostCapabilities()?.downloadFile) {
  let waiting = false;
  button?.addEventListener("click", async () => {
    if (waiting) return;
    waiting = true;
    let message = "Download started.";
    try {
      const { isError } = await app.downloadFile({ contents }, { timeout: 600_000 });
      if (isError) message = "The download didn't finish.";
    } catch {
      message = "The download couldn't be confirmed.";
    }
    waiting = false;
    if (status) status.textContent = message;
  });
} else {
  button?.remove();
}
```

The `waiting` flag blocks repeat clicks, and the three messages cover success, `isError: true`, and a rejected promise.